**Every case in my Claude API eval is correct and the code has no bugs that I can find. Is it ready to choose between two configurations?**

Not necessarily, because an audit has one more question to ask: can the eval detect the change you are testing? In other words, it needs enough signal for the decision you want to make. Task design, the group of checks about the cases themselves, raises a related point. Besides examining what each case asks and what counts as correct, it asks whether the case set as a whole can distinguish between the systems being compared. Individually correct cases don't settle that, so check it for your two configurations before trusting the scores.